**Claude Fable 5.2 thinking blocks and accounts**

Thinking blocks from Claude Fable 5.2 depend on the account that produced them. If a request includes blocks that another account generated, the API drops them. This affects applications that store conversations and replay them later through a different account. Replay each stored conversation through the account that produced it, or through an account linked to that one.